**What information actually goes into an MCP Server Card?**

*I'm about to write one for my hosted server and want to know what a client expects to learn from it.*

A Server Card, the static JSON description of a remote MCP server defined in SEP-2127, states the server's name and version and lists one or more remotes, the endpoints a client can connect to. Each remote carries three kinds of information:

- its URL, which may contain `{var}` templates to be filled in
- the headers and variables it needs
- the protocol versions it supports

A single card can offer several remotes, and the MCP Inspector web client lets you choose among them on import. Everything in the card is advisory, so the live connection's values win in any disagreement.